A bookkeeper at a small landscaping firm asks an AI assistant to clean up the same monthly expense spreadsheet, and she notices that it handles the task a little differently each month. She wants the steps to come out the same every time, and she would like a log she can look back at afterward. Recipe360, a plugin listed in the Claude marketplace on claude.com, is described as doing this. Its listing says: "Your AI runs your data workflows the same way every time, on any model, with a record of every run." The listing also states, "Your data stays on your computer." A data workflow here means a repeatable sequence of steps applied to data, such as her monthly cleanup. To try it, she opens the Recipe360 page in the marketplace and selects Add to Claude.